**Q: We took a plugin out of our marketplace's `marketplace.json` a while ago, and people could still use it in the Claude tab. After the December update it's gone. Is that a bug?**

No, that change was intentional. Claude Desktop v19.28495.1 (2026-12-15) changed plugin loading for third-party (3P) deployments: in the Claude tab, a plugin stopped loading once its marketplace's `marketplace.json` no longer listed it. Code already behaved this way, so the update brought the Claude tab into line with it. The change also reached backwards. Plugins that you had already taken off a list stopped at this update, which explains why yours disappeared only then. If people still need the plugin, its marketplace's `marketplace.json` has to list it.